When you think Claude has flagged something wrongly on your GitHub pull request, or you have context to add, you can answer in the finding's thread. Expect the thread to remain open afterward. Your answer is read by the next review of that pull request, which can then resolve the thread or respond with a single follow-up. This is how replies work in the managed Code Review service.